The renewal risk audit is a Claude Cowork workflow for sales teams. It covers every account that comes up for renewal in the current quarter and scores each one on three things: how the customer is using the product, how the customer's sentiment reads, and which executive commitments are still open. Claude Academy files it under Sales and lists it as a 15-minute use case.